**I can already send a single prompt and get a reply. Will "Building with the Claude API" teach me back-and-forth chats and how to control the responses, or does it stop at hello world?**

It goes well past a first request. This Claude Academy course teaches both single-turn and multi-turn conversations, with proper message formatting and context handling, which is what a back-and-forth chat needs. For controlling model behavior, it teaches system prompt configuration, temperature, response streaming and structured output formats. The setup side is included too: authenticating with the Anthropic API, managing API keys and configuring requests. The course expects Python proficiency, and its page says that it is retiring soon.